`creator_issuer` supplies the `issuer_url` of the identity provider of a session's creator, and `creator_subject` supplies that creator's single sign-on subject. A self-hosted Claude Managed Agents server reads them in `inference.headers` as `{ from: creator_issuer }` and `{ from: creator_subject }`. For the server API key, the issuer is `cma` and the subject is `server`. Use them to meter at your own model gateway, never to grant access. Calls to an inference provider's own hostname go out without them. Have the gateway strip both headers before forwarding, since a subject can be an email address.